**`CLAUDE_CODE_DISABLE_DEFERRED_TOOL_RESUME`**

`CLAUDE_CODE_DISABLE_DEFERRED_TOOL_RESUME` applies to Claude Code runs that resume or continue a session with `-p`. When the environment variable is `1`, Claude Code skips a deferred tool call at that point. Skipping does not block the call for good, because Claude can still repeat it. The variable needs Claude Code v2.1.328 or later and is ignored in a settings `env` block.

```bash
export CLAUDE_CODE_DISABLE_DEFERRED_TOOL_RESUME="1"
```